**Q: What reply does `is-this-a-problem` give for each type of calibration match? And if there's no match?**

The skill, in the product-legal plugin of Anthropic's anthropics/claude-for-legal repository, compares a question with your risk calibration table, a record of what your company blocks or waves through, and gives Claude four responses. A match on "usually FYI" gets one line saying it is fine. For "usually requires work", Claude is to name the work, such as a PIA (privacy impact assessment), vendor review or claims check, give the timeline from the table and offer to start it. With "usually blocks", Claude is to stop the asker, because the matter needs a real look before anyone commits to a date. When nothing matches, the skill has Claude say so openly and call for a human look.